**Decision guide: Claude refused a turn while Resumable Messages was enabled**

Use this guide for requests that enable Resumable Messages, a Claude Platform beta (header `resumption-2026-10-08`) on supported models such as `claude-opus-5-6`, `claude-sonnet-5-6` and `claude-haiku-5-5`. The feature continues an unfinished turn with a resumption token, which arrives only at the end of a response. It isn't available in AWS GovCloud, and on Amazon Bedrock's bedrock-runtime it works through InvokeModel only, not Converse.

**You want a different model to handle the turn.** Choose fallback. Resumable Messages works with it, so another model can take over a turn that was refused.

**You have no usable token and want to ask Claude to continue.** Send a `user` message after the complete blocks, and prepare the turn first. Each `tool_use` block, apart from skipped calls, needs a `tool_result` at the start of that message. After a refusal, those results must be error results, and you don't run the calls.

**You hold a fallback credit token.** That token comes from a request without Resumable Messages, so send its retry without `resumption` too. A Resumable Messages request that has a fallback credit token and no resumption token fails with a 400 `invalid_request_error` whose `error.details.error_code` is `resumption_token_required`.

**You would rather discard the turn.** Start again by sending the request with no token and without the turn's blocks, and remove the turn's output from your display.

**The response is unexpected and fits none of these cases.** Report it by giving support the request ID that belongs to that response.